**A Messages API hostname that contains the AWS region**

When the AWS region appears in the middle of a hostname that begins with `aws-external-anthropic.` and ends with `.api.aws`, followed by the path `/v1/messages`, the request is going to the Messages API (beta Create a Message) on Claude Platform on AWS. The URL therefore cannot be completed until a region is filled in. A curl command to that platform opens as follows, with headers, signing options and body coming after:

```bash
curl https://aws-external-anthropic.$AWS_REGION.api.aws/v1/messages \
```